**Capitec's rebuilt internet banking**

Capitec's internet banking, a second digital channel for the app-first South African bank, went to production in November 2026 after a rebuild with Claude Code, according to Anthropic's customer story on Capitec. A single engineer, who had never seen the codebase, took the build to staff pilot in four months working with Claude Code. Six engineers then hardened it for release. The rebuild was one of six AI experiments that Capitec chose on entering 2026.